**Q: Is `/schedule` the command for setting up a routine in Claude Code?**

Yes. A routine is the Claude Code feature that Anthropic describes as a proactive teammate that reads your repo and opens a pull request before you have opened your laptop, and you set one up with this command:

```
/schedule
```

The abstract for Anthropic's Code with Claude session on proactive agent workflows ties the two together. It promises that attendees will see one routine built end to end, and it says they will leave "one /schedule command away" from their first routine.